Whenever the booking server rejects a call, Fatima's Rust assistant for a community theatre aborts the whole question and shows the volunteer a raw error. Her code puts `?` straight after the tool call.

The Rust client in the official Model Context Protocol (MCP) tutorial (version 2026-07-28, rmcp crate) returns the failure to Claude instead. A rejected call is the model's mistake to correct, and every `tool_use` block (a tool request) still needs a matching `tool_result`. Inside the loop over those blocks, `name` and `id` come from the block and `params` is the call request:

```rust
let tool_result = match session.call_tool(params).await {
    Ok(result) => result,
    Err(error) => {
        final_text.push(format!("[{name} failed: {error}]"));
        tool_results.push(json!({
            "type": "tool_result",
            "tool_use_id": id,
            "content": format!("Tool call {name} failed: {error}"),
            "is_error": true,
        }));
        continue;
    }
};
```

Setting `is_error` to `true` marks the result as failed, and `continue` moves to the next call without ending the query.